Hours into producing show notes for a podcast network's back catalog, an agent signs off with a tidy to-do list of the remaining episodes and "let me know when you'd like these." The developer had been catching such endings with a regular expression.

Claude Fable 5.1 can be told to run this check itself. The recommended autonomy block, a system prompt addition for unattended work, contains this paragraph:

```text
Before ending your turn, check your last paragraph. If it is a plan, an analysis, a question, a list of next steps, or a promise about work you have not done ('I'll…', 'let me know when…'), do that work now with tool calls. That includes retrying after errors and gathering missing information yourself. Do not stop because the context or session is long. End your turn only when the task is complete or you are blocked on input only the user can provide.
```

Under this instruction, a closing to-do list is a cue for more tool calls, a failed transcript fetch gets retried, and a missing guest name gets looked up. Only completion or a need for user-only input ends the turn. A long session does not.